**Directory traversal and the text editor tool's `path` field**

Directory traversal happens when a file path reaches outside the directories that an application meant to expose. The Claude API text editor tool (`str_replace_based_edit_tool`) is a client-side tool that operates on the developer's local filesystem, and each of its commands (`view`, `str_replace`, `create`, `insert`) includes a `path`. The application should validate that `path` to prevent directory traversal, since its own code is what opens, creates or modifies the file.